**Postgres `SessionStore` schema: Python versus TypeScript**

`PostgresSessionStore`, the Claude Agent SDK for Python's reference Postgres adapter for the `SessionStore` transcript protocol, has a schema that differs from the TypeScript SDK's Postgres reference adapter in three ways. Python uses the table `claude_session_store`, while TypeScript defaults to `claude_session_entries`. Python marks the main transcript with the subpath `''`, while TypeScript uses `NULL`. Python stores `mtime` in epoch milliseconds, while TypeScript stores `created_at TIMESTAMPTZ`. Sharing one Postgres table across the two SDKs requires aligning on a single schema first.